`write:claude_code_managed_settings` is the Admin API key scope that the Claude API requires for setting an RBAC Group's Claude Code managed settings. The accepted credential for `POST /v1/organizations/claude_code/managed_settings/rbac_groups/{rbac_group_id}` is an organization-level Admin API key that carries this scope. The key is needed in addition to the beta requirements of the Claude Code Managed Settings API: the organization must be a Claude Enterprise organization enabled for the beta, and the request must send `anthropic-beta: ce-claude-code-managed-settings-2026-10-06`.